Claude may receive parts of a skill's body verbatim, as literal text, when the skill was synced from claude.ai and the Claude Code session runs in a terminal or in VS Code. Anyone writing a skill for a claude.ai account should allow for that possibility. The affected elements are `!` lines, `@` file references, and the placeholders `${CLAUDE_PROJECT_DIR}` and `${CLAUDE_SESSION_ID}`.